**Q: Which tools does the date-and-reminder agent use in Claude Academy's Vertex AI course? I want to recreate something like it.**

The example agent in the course on Claude with Google Cloud's Vertex AI has three tools, which are actions that Claude can call while working toward a goal:

- `get_current_datetime` returns the current date and time.
- `add_duration_to_datetime` adds time to a given date.
- `set_reminder` creates a reminder for a specific time.

None of them is complicated. The example relies on Claude to combine them rather than on a fixed order of calls. A question such as "What day of the week is it in 11 days?" is answered by calling `get_current_datetime` first and `add_duration_to_datetime` second.